A developer on a museum audio-guide project uses `--transform` and `--format` to shape what the `ant` CLI prints from successful Claude API calls. She wants failed calls trimmed in a similar way, since full error bodies clutter her build logs.

Error responses have their own pair of flags. `--transform-error` works like `--transform`, selecting part of the response, and `--format-error` works like `--format`, setting the output format, but both act on error responses. This command keeps only the `error.message` field:

```bash
ant beta:agents retrieve --agent-id agent_011CZZVDfwpymJkThABEftc3 \
  --transform-error error.message --raw-output
```

If the expression passed to `--transform-error` matches nothing, the CLI prints the whole response body. A complete body appearing in her log despite the flag therefore points to an expression that found no match in that error.